A person who wants to look up a balance, review orders, study the market or backtest a trading strategy on Revolut X can ask for these things in natural language inside Claude. The plugin that provides this shares the name Revolut X. It appears in the Claude marketplace, and its maker is Revolut LTD.